**Q: I keep seeing "CARM" in connection with Prosper Global. Is that just a complaints hotline?**

It is broader than a hotline. CARM stands for Community Accountability Reporting Mechanism, and it is the humanitarian organization Prosper Global's community feedback system. Program participants and the people living around them use it to ask questions, make suggestions, and report problems, ranging from questions about assistance to safeguarding concerns and complaints about staff conduct. Hotlines are one intake channel, alongside forms, help desks, and in-person conversations. Reports very often come in one of dozens of local languages, including Burmese, Ukrainian, Spanish, and French. Most reports are ordinary program feedback, but some are serious and need escalation.